An advertising agency bills each client for the AI work done on its campaigns. Today an operations developer keeps a spreadsheet that maps claude.ai projects to client names and splits the Claude Enterprise bill by hand every month.

Project tags replace that spreadsheet. They classify a Claude Enterprise organization's usage and cost. On December 10, 2026, the Admin API for project tags became available in beta, with three abilities: listing tag keys, adding values to a tag key's list, and setting tags on claude.ai projects from your own systems. When the agency signs a client, its CRM can add the client as a value and tag the new project.

For the monthly split, the Usage and Cost Analytics API gained breakdowns by claude.ai project and by project tag that same day. Those breakdowns were in beta for Claude Enterprise organizations with access to project tags.